**Q: What exactly do I run to check a Claude Enterprise MCP tunnel release is authentic?**

Use cosign 3 or later in bash or zsh. For the chart and both images, `cosign verify` checks the signature and `cosign verify-attestation --type slsaprovenance1` checks provenance. Both commands take the same identity and issuer flags. Replace the placeholders with digests from the MCP tunnel releases page.

```bash
(
  set -- \
    --certificate-identity-regexp '^https://github\.com/anthropics/(mcp-gateway|tunnel)/\.github/workflows/publish\.yml@refs/heads/main$' \
    --certificate-oidc-issuer https://token.actions.githubusercontent.com
  for REF in \
    us-docker.pkg.dev/anthropic-public-registry/charts/tunnel@<chart-digest> \
    us-docker.pkg.dev/anthropic-public-registry/images/tunnel-gateway@<gateway-digest> \
    us-docker.pkg.dev/anthropic-public-registry/images/tunnel-client@<client-digest>
  do
    cosign verify "$@" "$REF" > /dev/null &&
      cosign verify-attestation --type slsaprovenance1 "$@" "$REF" > /dev/null &&
      echo "Verified $REF" || exit 1
  done
)
```

A full pass prints three `Verified` lines.